**Q: Where does Claude get its instructions for actually building the PowerPoint file when it runs S&P Global's funding-digest skill?**

They come from a nested skill, meaning a second skill file that funding-digest points to. The funding-digest skill, part of the S&P Global plugin in Anthropic's anthropics/financial-services repository, tells Claude to read `/mnt/skills/public/pptx/SKILL.md` before generating the PowerPoint. It also names that file's sub-reference, `pptxgenjs.md`, which is the one for creating a slide from scratch. The order matters in the instruction: the reading comes first, and generation of the one-slide PPTX briefing comes after it.